# Code review: moving a ticket classifier from Claude Opus 5 to Claude Fable 5.2

The pull request changes the model ID and leaves the rest of the Messages API request body alone. The relevant JSON fields now read:

```json
{
  "model": "claude-fable-5-2",
  "thinking": {"type": "disabled"},
  "tool_choice": {"type": "tool", "name": "record_ticket"}
}
```

**Scope of the migration.** A new model ID is not enough here. Claude Fable 5.2 keeps adaptive thinking always on and doesn't support forced tool use, and both rules are breaking for code coming from Claude Opus 5 or an older Claude Opus model. Code from Claude Fable 5 or Claude Mythos 5 would meet only the forced tool use break. From Claude Opus 5.5, Claude Opus 5.6, Claude Fable 5.1 or Claude Mythos 5.1, neither rule is new.

**`thinking`.** The value `{"type": "disabled"}` returns a 400 error, so delete the field. Depth is governed by effort, which has five levels on this model: `low`, `medium`, `high`, `xhigh` and `max`. Begin with the API default, `high`, where most of the capability gain is already present.

**`tool_choice`.** Naming a tool returns a 400 `invalid_request_error`, and `{"type": "any"}` fails the same way. The aim is schema-valid JSON, so use `{"type": "auto"}` and set `strict: true` for strict tool use. JSON outputs would also serve.

**One condition on `strict`.** Strict tool use and JSON outputs are both structured outputs features. Neither is available for Claude Fable 5.2 or Claude Mythos 5.2 in an organization with customer-managed encryption keys. Code running in such an organization leaves `strict` out and validates the tool input itself.

**Requested fields:**

```json
{
  "model": "claude-fable-5-2",
  "tool_choice": {"type": "auto"}
}
```